**I assumed the WeInc plugin was built by Anthropic, since it shows a "Verified" label in the Claude marketplace. Is that right?**

No, Anthropic didn't build it. The marketplace listing says "Made by WeInc", so the developer is WeInc itself. The Verified label refers to the developer tier, and the marketplace defines it this way: "Verified plugins come from developers whose identity Anthropic has verified." For this plugin, then, the label tells you that Anthropic has confirmed the identity of the developer behind it. Authorship and tier are two separate fields on the listing: the maker is WeInc, and the developer tier is Verified.